"Don't overthink this" had been pasted at the top of every prompt in a real-estate listing rewriter, its developer's attempt to stop paying for long reasoning on three-sentence blurbs.

Claude Platform has a setting for the purpose: effort. The rewriter runs on Claude Opus 5.5 with thinking, where the tokens Claude uses to reason are billed as output tokens. At a lower effort level, Claude Opus 5.5 thinks less often and for less time, so fewer thinking tokens are charged.

The trade-off is quality on hard tasks. A plain blurb may be fine, while a listing that merges conflicting notes from two agents may come out worse. The way to choose is to run a sample of real listings, easy and difficult, at different effort levels, then compare the results along with `usage.output_tokens_details.thinking_tokens` in each response.